**Our tool catalog keeps growing. How do we stop the cost of each Claude API agent run from growing with it?**

Keep the core tools loaded and mark the extra ones `defer_loading`, which places them behind tool search instead of loading every definition up front.

Anthropic tested this on a 20-issue triage job on Claude Sonnet 5 with prompt caching on. With the added tools deferred, a run cost $0.55 to $0.56 at every catalog size from 7 to 502 tools. At 502 tools that was 45% less than the $1.02 cost of loading everything. Every run answered 15 to 18 of the 20 issues correctly, with or without tool search. Note that no run called a catalog tool, so the saving reflects definitions that went unused.